**Prompts, `CLAUDE.md`, skills and hooks: controlling what Claude Code does**

Prompts, `CLAUDE.md` and the skills Claude picks up itself are the non-deterministic ways to steer what Claude Code does, meaning Claude reads them and decides how to act. Hooks are a deterministic way, meaning the user configures them and Claude Code applies them. A second deterministic control concerns skills: the user configures which skills only the user can start.